After the upgrade from `claude-mythos-5-1` to `claude-mythos-5-2` on the Claude API, a patch-verification agent fails at once with 400 errors. It operates a virtual machine by viewing the screen, and it consults a second model for guidance. The organization is verified through Anthropic's verification programs, as Claude Mythos 5.2 requires.

Two tool settings were left behind. Computer use through `computer_20251124` returns a 400 error on Claude Mythos 5.2 everywhere except Amazon Bedrock, where the earlier tool works. The developer declares `computer_toolset_20260801` instead and updates the agent loop for the toolset.

The second model is set through the advisor tool, which is in beta. The main model is called the executor, and a Claude Mythos 5.2 executor accepts only `claude-mythos-5-2` or `claude-fable-5-2` as the advisor's `model`. A Claude Mythos 5.1 or Claude Fable 5.1 advisor returns a 400 error.